# Decision guide: who answers when a TypeScript Agent SDK session needs input

An agent started with `query()` can stop for two kinds of input. A permission prompt asks whether a tool call may run. An elicitation is a request for user input from an MCP server. Separate options govern each.

**Which mode should the session start in?**
Set `permissionMode`. If you leave it out and nothing else chooses a mode, such as a `permissions.defaultMode` setting, the session begins in `default`. Pass the option explicitly when you want the code to state the mode.

**Is a person or a program available to approve tool calls?**
If so, keep `permissionPrompts` at its default of `'host'`. Prompts then go to your `canUseTool` callback or to the MCP tool whose name you give in `permissionPromptToolName`. If nothing can answer, choose `'none'`, which denies the calls that would have prompted. `permissionPrompts` needs Claude Code v2.1.259 or later.

**Do your MCP servers ask users questions?**
Provide `onElicitation`, whose signature is:

```typescript
(request: ElicitationRequest, options: { signal: AbortSignal }) =>
  Promise<ElicitationResult>
```

It runs when an MCP server requests user input and no hook has handled the request first. Without the callback, unhandled requests are declined automatically, which may be acceptable for a session with no user present.

**Do you want plans written your way?**
Combine `permissionMode: 'plan'` with `planModeInstructions`. The string replaces the default plan-mode workflow body. It does not replace everything, because the CLI adds its plan-mode preamble and a footer telling Claude how to hand over the plan.